**Can a clean log hide a wrong domain or certificate?**

An engineer sees `2/2` on every gateway pod and `relay authenticated` in the tunnel client's log, and wonders whether the Claude Enterprise MCP tunnel is finished. It isn't yet proven. That output says the connect token was accepted, but it is not evidence about the tunnel domain or the certificate. The one step that proves both correct is the verification tool call, in which a member of the organization asks Claude to use a tool from a connector that goes through the tunnel.